**Q: My understanding is that Claude Code subagents are completely walled off from one another and can only report back to the parent conversation. Is that always so?**

Not always. A subagent is a worker that Claude spawns with its own isolated context, and it does return a summary to the conversation that spawned it. However, subagents that Claude named when it spawned them can also message each other. The condition matters: this ability applies to subagents that were given a name at spawn time.

Don't confuse it with cross-session messaging, a separate Claude Code feature in which Claude delivers a message from one of your own sessions to another of your sessions.